Tracing one failed Claude API call among thousands is easier when the error payload itself identifies the request. Anthropic made that change on August 19, 2025, by including the identifier directly in error response bodies, alongside the `request-id` header that already existed. The value that appeared in both places is the request ID.